**Could an org-level AWS policy be what's blocking us? We're linking an AWS account in Anthropic's Verification Portal, the setup matches the instructions, and we still get "Couldn't verify access". What should I ask our platform team?**

Yes, it could. First rule out the simpler explanations: wait a minute, click **Try again**, and go through the likely causes that the Verification Portal lists under the message.

When none of those causes fits, take one specific question to your AWS admins: does a resource control policy stop principals outside our AWS organization from assuming roles? A principal is the identity that makes a request, and a policy of that kind is the AWS-specific thing to check once the portal's own list is exhausted.